**Replacing, extending, or keeping a Claude Code system prompt**

You can swap out Claude Code's default system prompt or add to it, using inline text or a file either way. Swapping it out entirely is done with `--system-prompt` for inline text and `--system-prompt-file` for a file. Adding to it is done with `--append-system-prompt` and `--append-system-prompt-file`, split the same way.

```bash
claude --system-prompt "You are a Python expert"
claude --append-system-prompt "Always use TypeScript"
```

A separate question is whether a conversation holds on to its starting prompt, which `--system-prompt-snapshot` answers. Interactive sessions and non-interactive runs support all five flags.